**Q: Who are FutureHouse, and what do they do with Claude?**

FutureHouse is a small nonprofit based in North America that works on research automation in the life sciences. It uses Claude, accessed through the Claude Platform, to power a set of AI agents built for scientists. According to Anthropic's case study on FutureHouse, those agents help researchers with three things: navigating complex scientific literature, generating hypotheses and accelerating the pace of biological discovery. The case study lists four specialized agents, each aimed at a different stage of the scientific process, and credits them with expert-level analysis of the literature and comprehensive citation tracking.